**Keep-tail compaction with thinking blocks: can I split the history anywhere?**

No. Keep-tail compaction (beta, header `compact-2026-09-04`) summarizes the messages before a cut point and keeps the rest verbatim. On a Claude model with preserved thinking, when you send thinking blocks back, one of the conditions for kept thinking limits where that cut can fall. A cut between an `assistant` reply and the next `user` message satisfies it.

This Python split lands there when each turn in `history` is one `user` message plus one `assistant` reply and the history ends with a reply:

```python
KEEP_TURNS = 2
split = -2 * KEEP_TURNS
older, recent = history[:split], history[split:]
```

The `older` messages go into the compaction request, and `recent` begins with a `user` message.